**Q: I paused memory in Claude Desktop on third-party (3P) in the middle of a chat. That cuts it off instantly, right? And what about chats I start during the pause?**

A: Not necessarily instantly. Chat doesn't use memory, the notes Claude keeps across chats and tasks, while memory is paused, but a conversation that is already open doesn't always stop at once. Don't count on the pause taking immediate effect in the chat you were in the middle of.

For conversations that begin during the pause, the version matters. In Claude Desktop 20.24353.0 or later, such a conversation starts using memory once you turn memory back on, so starting a chat during a pause doesn't keep it memory-free afterward.